To keep costs down, a weather-analytics startup packs its small cluster nearly full. A developer rolls out a change to the stack that lets Claude query the forecast archive, and the new pod stays in `Pending`.

The likely place to look is cluster space. A Helm rollout of a Claude Enterprise MCP tunnel adds a pod, so `Pending` calls for checking that the cluster has room for that additional pod. It should be sorted out immediately, as the old pods serve only until they restart.

Several other statuses have fixes of their own, including `CrashLoopBackOff`, `Init:Error`, `Init:0/1` and `CreateContainerConfigError`. For a status without a specific fix, the developer describes the new pod:

```bash
kubectl -n mcp-tunnel describe pod <pod>
```

Whatever that output names gets corrected, and then the change is applied. An install with another name substitutes it for `mcp-tunnel`.